The inventory-planner skill in Anthropic's Small Business plugin has a procedure for businesses without a year of sales history. Claude states how much history it has and asks the owner one question for a rough seasonal multiple; otherwise it plans on the current rate and adjusts as that moves. The buy list is then labeled with the number's origin, for example "Sized at 1.8x current velocity per your estimate, not from history." The skill notes that an unlabeled adjusted number is indistinguishable from a computed one six weeks later, and that the label lets the owner recalibrate next quarter.